Which import a Claude Managed Agents (beta) class needs in Java follows from the request it is used in. Classes for creating a session, namely `SessionCreateParams`, `BetaManagedAgentsSessionAsyncToolsEnabledParams` and `BetaManagedAgentsAgentParams`, come from `com.anthropic.models.beta.sessions`. The last of these identifies an agent yet lives in the sessions package. Classes for defining an agent, such as `AgentCreateParams`, `BetaManagedAgentsModel`, `BetaManagedAgentsAutoPolicy` and the toolset and tool config params, come from `com.anthropic.models.beta.agents`.

```java
import com.anthropic.models.beta.sessions.BetaManagedAgentsAgentParams;
import com.anthropic.models.beta.sessions.SessionCreateParams;
import com.anthropic.models.beta.agents.AgentCreateParams;
import com.anthropic.models.beta.agents.BetaManagedAgentsModel;
```